A plant that wants help pricing make-to-order jobs from drawings, writing up nonconformances and 8D problem-solving reports, working out why equipment broke down, reporting its morning numbers, or merging exports and systems into a single dataset can find skills for each of these jobs in one plugin. That plugin is Claude for Manufacturing, the manufacturing entry on the plugin marketplace at claude.com.